The CA (certificate authority) that the setup component creates for a Claude Enterprise MCP tunnel has a 5-year lifetime, and its job is to sign the server certificate. Its expiry makes requests fail. To replace it, you need a new setup token from an Owner. Check the tunnel's CA count as well: a tunnel holds only 2 CA certificates that aren't revoked, and an expired certificate still counts as one of them.